Each `mcp_servers` entry on a Claude Managed Agents agent (beta, `anthropic-beta: managed-agents-2026-04-01`) declares an MCP server without authenticating to it. The entry below, from a raw HTTP `POST /v1/agents` body, holds `type`, `name` and `url` and nothing more:

```json
"mcp_servers": [
  { "type": "url", "name": "my-tools", "url": "https://my-mcp-server.example.com/sse" }
]
```

The credentials belong in a vault. You attach that vault later, in the `POST /v1/sessions` body that creates the session:

```json
"vault_ids": ["vlt_abc123"]
```